To speed up a bug report, a freelance tester considered pasting another commenter's personal email address into an issue thread on anthropics/claude-code-action so that others could reach her. He had not asked her first.

The Code of Conduct for Anthropic's Claude Code Action lists this as unacceptable: publishing others' private information, such as a physical or email address, without their explicit permission. He would need her explicit permission before posting it.

The same list has four more examples. One is sexualized language or imagery, and sexual attention or advances of any kind. Another is trolling, insulting or derogatory comments, and personal or political attacks. Harassment is unacceptable whether public or private. The last example is broad, covering other conduct that could reasonably be considered inappropriate in a professional setting.